**To compare old and new behavior, the Code Modernization plugin has to run the old system somewhere. I take it that it stays away from production unless I've approved that in the plan?**

That's right. The Code Modernization plugin for Claude Code takes its baselines from the legacy code running locally, or running against a test environment that you named. Its README puts production services, third-party services, new accounts and real data off limits unless the plan you approved names them. Two further safeguards apply: a token that appears in a recorded response is replaced before anything is saved, and every command stops the servers it started.